**Q: I assumed the perjury line in a DMCA notice means I'm swearing under oath that the use isn't fair use. Is that how the ip-legal takedown skill treats it?**

No. According to the takedown skill in the ip-legal plugin (anthropics/claude-for-legal), the perjury statement required by §512(c)(3)(A)(vi) covers two things: the accuracy of the identification in the notice, and the sender's authority to act for the rights owner. It does not apply to the fair-use determination itself. That does not make a bad fair-use call safe, though. The skill adds that liability under 17 U.S.C. §512(f), the provision on knowing material misrepresentations, reaches both the accuracy-and-authority matters and the fair-use determination.